**Q: An older tutorial told me to run the `/agents` wizard to make a subagent in Claude Code, but I can't find it. What do I do now?**

The `/agents` wizard was removed in Claude Code v2.1.198, so that tutorial is out of date for you. A custom subagent is created by adding an agent markdown file in `.claude/agents`. You can write the file by hand or ask Claude to create it for you. One detail catches people making their first subagent: if the `.claude/agents` directory didn't exist when your session started, restart Claude Code so that it loads the new subagent.